**Questions from a team lead about rolling out Daily bookends in Claude Cowork**

*What is it, and how long does it take?*
"Daily bookends" is a Claude Academy use case for Claude Cowork, listed at about 10 minutes. It pairs a one-page briefing that starts the day with a wrap that closes it.

*What does the evening half record?*
The wrap comes from `/update`, a skill in the Productivity plugin. It notes what landed and what slipped, then queues the item that tomorrow opens with. Its morning counterpart is `/start`.

*Do we have to accept the skills as the plugin ships them?*
No. A plugin skill is only a starting point. You can shape it with your own practices and expertise, or save what you've done in a task as a skill of your own. This prompt covers both routes:

```text
Make what we've done in this task so far into a skill, or edit the /start skill with my feedback.
```

After a few minutes of conversation, the skill runs with your standards from then on.

*What do teammates get if I share my versions?*
Your customized `/start` and `/update` hold your channel list, your priority rules and your tone. Sharing them lets anyone on the team open and close the day with the same one-page rhythm, so that nobody has to ask "what did I miss" in standup.